How can a backyard weather-station service exercise its new-user path before Claude shows anyone the sign-up choice? The developer has a test server, a browser that isn't logged in to the product, and a Claude account that is on the test app's **Test users** list and has no account on the test server.

For sign-up from a connector (signing in with Claude, beta), clicking **Continue with Claude** adds `idp_hint=claude` to Claude's request. A tester adds it by hand. Add the test server to Claude as a custom connector and connect it. When the browser reaches the authorization endpoint, append `&idp_hint=claude` and load the URL again:

```text
https://auth.example.com/authorize?response_type=code&client_id=CLAUDE_CLIENT_ID&...&idp_hint=claude
```

`CLAUDE_CLIENT_ID` is the client ID that the server uses for Claude. If the endpoint redirects at once, copy its URL from the browser's network panel. If the service has its own **Continue with Claude** page, click its button.